**`downloadable` in the Claude API's FileMetadata**

`downloadable` is an optional boolean field of the FileMetadata object, which the Claude API's List Files endpoint (`GET /v1/files`) returns for each file in its `data` array. The field states whether the file can be downloaded. Its default is `false`. In this excerpt from a listing, the file `document.pdf` is marked as not downloadable:

```json
{
  "id": "file_011CNha8iCJcU1wXNR6q4V8w",
  "filename": "document.pdf",
  "type": "file",
  "downloadable": false
}
```